Unread mail can be grouped with simple string checks in the email-agent demo of Anthropic's claude-agent-sdk-demos repository. An email counts as urgent when its lowercased subject contains "urgent" or "asap", or its sender contains "boss@company.com". It counts as a newsletter when the sender contains "newsletter" or "noreply", or the subject contains "unsubscribe". A third group holds emails whose `hasAttachments` is true. Regular emails have no filter and are computed by subtraction:

```typescript
const other = unread.length - urgent.length - newsletters.length;
```

These rules come from `daily_summary`, an example listener (event-driven TypeScript script) that summarizes unread mail each morning.